A candle maker wants Claude Code to turn one product photo into a short video ad, and she is worried about paying for a clip she never meant to order. The QuickDesign skill, whose rules sit in `confirmation-rules.md` in the anthropics/claude-plugins-community repository on GitHub, builds two mandatory pauses into any paid generation pipeline.

Gate 1 comes before anything is generated: Claude writes a plan summary and waits for her to say "go". Gate 2 applies when a banana edit, meaning an image edit made with Nano Banana, will serve as the reference for Seedance reference-to-video (R2V). Claude generates the edit, shows it to her, waits for her visual approval and only then runs Seedance. The skill's stated reason is that skipping either gate burns the user's credit and trust.